In-house users by default have `Enabled` set to `✗` under `## Matter workspaces` in the practice-level CLAUDE.md, so no matter selection is needed and practice-level context applies. The case differs when the setting is enabled but no matter is active. Claude is then told to ask, "Which matter is this for? Run `/commercial-legal:matter-workspace switch <slug>` or say `practice-level`." These instructions come from the stakeholder-summary skill, the contract-summary skill in the commercial-legal plugin of Anthropic's claude-for-legal GitHub repository.